To have Claude Cowork repeat a job automatically, for example capturing decisions from team threads each weekday, you can either ask Claude in conversation or use the Scheduled item in the sidebar. If the job relies on a local folder, Claude can reach it only while the machine is powered on, not asleep, and running the Claude desktop app. The feature that does this is called a scheduled task.